A developer at a property management firm glues a tenant's question and several lease excerpts into one long string with dashes between them. Reading his own logs, he can barely tell where the question stops and the excerpts begin.

The Claude Cookbook's retrieval augmented generation (RAG) guide from July 2024 gives him a cleaner layout. Its Python answer-generation prompt, sent to `claude-haiku-5-5`, wraps the user's question in `<query>` XML tags and the retrieved context in `<documents>` XML tags. A sentence before each block says what it holds, and the documents are described as context for answering the query:

```python
prompt = f"""
You have been tasked with helping us to answer the following query:
<query>
{query}
</query>
You have access to the following documents which are meant to provide context as you answer the query:
<documents>
{context}
</documents>
"""
```

He puts the tenant's question in `query` and the lease excerpts in `context`, then adds his answering instructions after the closing `</documents>` tag.